After a reorganization, Fatima has about two hundred abandoned Plugins to clear from her university's Claude Enterprise organization. Meanwhile a colleague's job is busy uploading and editing other Plugins. She wonders how fast her loop can run.

The Plugins API's Delete Plugin endpoint, `DELETE /v1/organizations/plugins/{plugin_id}`, has a rate limit of 60 requests per minute per organization. The limit is counted for the whole organization, and it is shared by all Plugins API requests that create, change, or delete something. Her deletions and her colleague's writes draw on the same 60.

With nothing else writing, two hundred deletions take more than three minutes. While the other job is active, Fatima has fewer than 60 requests a minute to herself, so she should pace her loop lower or agree with her colleague on separate times.